# Decision guide: desktop app or CLI for iOS Simulator testing

Claude Code can reach Apple's iOS Simulator from two places, and they work differently.

| | Claude Code Desktop | Claude Code CLI |
|---|---|---|
| How Claude reaches the simulator | Direct control | Through computer use |
| Computer use needed | No | Yes |

**Choose Claude Code Desktop if you want to keep using your screen during testing.** Its iOS Simulator pane, in public beta on macOS, lets Claude control the simulator directly. Claude installs the app, taps through it, and reads the device screen to verify its own changes while you watch. The desktop app might ask you to allow a simulator device the first time Claude uses it.

**Expect computer use if you work from the CLI.** That is the route by which Claude gets to the iOS Simulator from the command line.

Before settling on the desktop pane, answer these questions:

- *Does the session run on your Mac?* Claude needs a Claude Desktop session that does, and a local session is one example.
- *Is the software recent enough?* The minimums are Claude Desktop v1.24012.0 and macOS 15.
- *Is Xcode installed with the iOS platform?* Apple's simulator tooling isn't bundled with the desktop app, so the simulator devices come from Xcode.
- *Is your account eligible?* The pane covers Pro, Max, Ultra, Team, and Enterprise plans, but not third-party providers or Enterprise organizations with a HIPAA configuration enabled.